Organizations differ in security posture and in the constraints of their infrastructure, and neither should keep them from using AI coding assistance. What ensures this is that agentic coding solutions can be deployed either in the cloud or locally. The argument for offering both cloud-based and local deployment is made in Anthropic's Code Modernization Playbook.